Someone who needs to review a model's reasoning, who has a task with several analytical steps, or who wants particular factors taken into account can ask for the reasoning directly in the prompt. The same applies where Claude's extended thinking feature, which automates structured reasoning, is not available; as of November 10, 2025, Anthropic named the free Claude.ai plan as such a case. For all four situations, Anthropic's article "Best practices for prompt engineering for 2026" recommends manual chain of thought prompting, that is, asking for step-by-step reasoning ahead of the answer.